An agronomist is preparing three figures and wonders whether one set of shades can serve them all: rainfall amounts, yield change above or below zero, and crop type. The data-visualization skill in Anthropic's Data Analyst plugin (anthropics/knowledge-work-plugins) matches the color scheme to the kind of data, so each figure gets a different answer. Rainfall is sequential data, meaning ordered values, and calls for a single-hue gradient from light to dark. Yield change is diverging data, meaning data with a meaningful center, and calls for a two-hue gradient with a neutral midpoint, which here sits at zero. Crop type is categorical data, for which the skill recommends distinct hues. It sets a limit on those hues: a maximum of 6–8 before the chart gets confusing.